A team lead named Tomás has been asked whether a plugin his developers want will cover their everyday work, and he needs a plain inventory before he answers.

The plugin is Agentforce ADLC (Agent Development Life Cycle), listed in the Claude marketplace. It includes seven skills:

- `agentforce-architecture-analyze`, for an architecture snapshot of one agent
- `agentforce-bot-upgrade`, for upgrading Einstein Bots into Agentforce agents
- `agentforce-d360-analyze`, for a Data Cloud 360° view of a single session
- `agentforce-generate`, for building, repairing and deploying agents with Agent Script
- `agentforce-observe`, for analyzing production behavior and managing Agent Health Monitoring alerts
- `agentforce-persona-generate`, for designing an agent persona
- `agentforce-test`, for functional and security test suites

With all seven names in front of him, Tomás can match each skill in Agentforce ADLC against the tasks his team handles.